**I set `CLAUDE_CODE_AUTO_MODE_MODEL` a while back, and now auto mode keeps saying that exact model is temporarily unavailable. Just an outage I should wait out?**

Probably not, if the message returns on every retry and names the model you put in `CLAUDE_CODE_AUTO_MODE_MODEL`. In that situation, check whether the API or cloud provider your Claude Code session runs on actually serves that model ID. If it doesn't, you have two ways out: point the variable at a model ID the provider does serve, or unset the variable so auto mode goes back to its default classifier model, the model it uses to judge whether an action is safe to approve automatically.